**A watch won't start, or `/desktop` is missing**

If a `/ship` watch or a `/steward` watch doesn't start, or `/desktop` is unavailable on a Linux machine, check whether the Claude Code conversation is a background session. Those limits hold even after you attach, which means entering the session's full conversation from agent view (`claude agents`, in research preview). The `/desktop` limit is specific to Linux. Attaching generally gives you working commands, keyboard shortcuts and features, and these are exceptions to that rule.